# Annotated log: three 403s from one Compliance API integration

Each entry below is a 403 `permission_error` from the Claude Compliance API. The list after `Got:` states the scopes the key holds, which lets an on-call engineer diagnose the mismatch without signing in to claude.ai or the Claude Console.

**Entry 1: `GET /v1/compliance/activities`, key prefix `sk-ant-api01-`**

```text
Missing required scopes. Got: ['read:compliance_user_data'] Needed one of: ['read:compliance_activities', 'read:org_audit']
```

The prefix identifies a Compliance Access Key. It holds neither scope that the Activity Feed accepts. Two fixes exist: a new key that includes `read:compliance_activities`, or a Claude Console Admin API key that carries that scope.

**Entry 2: the same endpoint, key prefix `sk-ant-admin01-`**

Someone tried the second fix with an Admin API key found in an old configuration, and the feed refused it too. The key had been created while the Compliance API was not enabled for the organization, and such keys do not carry `read:compliance_activities`. An Admin API key helps here only if it has the scope.

**Entry 3: a roles endpoint, key prefix `sk-ant-api01-`**

```text
Missing required scopes. Got: ['read:compliance_user_data'] Needed one of: ['read:compliance_org_data', 'read:org_audit']
```

This message belongs to the organizations, roles, groups, effective-settings and Security posture endpoints. It commonly arises in two ways: a Compliance Access Key created without `read:compliance_org_data`, as in this entry, or a Console Admin API key used in its place. Switching to an Admin API key would therefore not have helped. The team created a Compliance Access Key with `read:compliance_org_data` selected.